Upgrading to a more capable Claude model counts as a latency lever on the Claude API, not only a quality one. Such a model sometimes completes a task in fewer turns, which can shorten the total wait. The word "sometimes" matters: the effect is confirmed on an eval, in seconds per completed task. The upgrade also has a price. A larger model costs money, and whatever it adds per task is counted against the cost limit set for the application.